Deciding when to re-read a Claude Tag Slack channel comes down to one timestamp, which advances whenever a setting is changed. The reverse inference fails: the timestamp may also advance because of a change to something that appears in no response, so a newer time is a cue to fetch the channel again and is no proof of an altered setting. Bundle attachment or detachment alone leaves it where it was. The Anthropic Terraform provider exposes it as `updated_at` in `anthropic_beta_claude_tag_slack_channels`.

```hcl
data "anthropic_beta_claude_tag_slack_channels" "example" {
  slack_workspace_id = "T0123ABCD"
}

output "last_changed" {
  value = data.anthropic_beta_claude_tag_slack_channels.example.items[*].updated_at
}
```